**Full list of Managed Agents error types with their status codes?** *Building an enum for our monitoring dashboard.*

A failed Claude Managed Agents (beta) request names its error kind in the body's inner `error.type`, not in the top-level `type`, which is `"error"`. There are nine values, each paired with an HTTP status:

| `error.type` | Status |
|---|---|
| `invalid_request_error` | 400 |
| `authentication_error` | 401 |
| `permission_error` | 403 |
| `not_found_error` | 404 |
| `conflict_error` | 409 |
| `request_too_large` | 413 |
| `rate_limit_error` | 429 |
| `api_error` | 500 |
| `overloaded_error` | 529 |

Watch the spelling of the 413 entry when you write the enum: `request_too_large` is the only value without an `_error` suffix. Keep the dashboard's grouping off the `message` field for conflicts, which are detected by status 409 because the text can change.